**Event names for video in Zoom Contact Center on the web**

Handling video in a Zoom Contact Center web integration means knowing six event names. One is named for a start, `video-start`, and three end in `-end`: `video-end`, `video-click-end` and `video-force-end`. Alongside them are `notification-join-call` and `task-created`. The Zoom plugin for Claude, found in Anthropic's knowledge-work-plugins repository, groups these six as the video client events in its Contact Center Web Reference Map.

```
video-start
video-end
video-click-end
video-force-end
notification-join-call
task-created
```